Unstructured Transform, a plugin in the Claude marketplace, can extract structured JSON from a document. The extraction runs against a schema that the user provides. The plugin can also draft that schema for the user. This capability comes in addition to its configurable pipeline of partitioning, optional vision-language enrichment, chunking for retrieval and embedding generation.